A ZAK token (Zoom Access Key) is the short-lived credential that authenticates a bot as a specific Zoom user, and Zoom checks its expiry only at join time. Once the bot is in the meeting, the token running out does not remove it. The Zoom plugin for Claude lists this among the token's key properties, under "Expiry checked at join".